The head of advisor technology at a large firm notices that account balances live in one system, while what clients say about their goals and life events lives in meeting notes elsewhere. He wants to know what the firm's AI meeting assistant vendor says about joining the two.

The vendor is Zocks. Mark Gilbert, its CEO and Co-founder, was quoted in Anthropic's announcement of Claude for Financial Advisors, originally published September 14, 2026. He said the expanded collaboration between Claude and Zocks brings together data and personal client context that used to be fragmented across sources and systems. He added that it "gives enterprise firms greater flexibility to build AI workflows around how their advisors actually work."

Gilbert's reason is that good advice depends on knowing what is going on in a client's life, not just in their accounts. The Zocks connector brings Claude profiles, goals, life events and commitments.